**From operational tasks to MCP servers**

Investigating errors in a project that uses Sentry points to Sentry MCP, and managing containers points to Docker MCP. Cross-session memory is the role of Memory MCP, while Slack MCP handles team notifications. Cloud resources on AWS are managed through AWS MCP. Issue management in Linear uses Linear MCP, and issues, PRs and actions in a GitHub repository use GitHub MCP. Claude draws these suggestions for Claude Code from the `claude-automation-recommender` skill in Anthropic's claude-code-setup plugin.